Communities, portals and help centers are kinds of Salesforce Experience Cloud sites, and listing or inspecting them is the job of one skill in the Cirra AI Salesforce Admin plugin. Someone who wants to see which Experience Builder templates are available would use that skill as well. On the Claude marketplace at claude.com, this Experience Cloud site expert is listed as sf-experience-cloud.